Setting up a workspace for a new project or team in the Claude Console calls for two inputs from an organization admin: a name, and a color that helps identify the workspace visually. Both are entered at `platform.claude.com/settings/workspaces/new`. The admin reaches that form from the Workspaces page (`platform.claude.com/settings/workspaces`) by clicking **Create workspace**, and finishes by clicking the button with the same label, **Create workspace**.